**The bespoke generation code fallback**

Bespoke generation code is an exception on the Word path of the `k12-lesson-differentiation` skill in anthropics/k12-teacher-skills. Claude writes such code from scratch only if the user explicitly asks for an artifact or layout that the bundled renderer cannot express, such as a different document type, a landscape poster or a slide deck. Content still comes from the same `differentiation.json`, especially its `shared` registry, so the artifact stays consistent with the others, and Claude tells the user this path is slower. On the canvas, such artifacts are more artboards.